A successful response can mislead a developer if an intermediary quietly worked around a failure to produce it. Suppose an SDK wrapper catches a 400 error from the Claude API on a model with preserved thinking, handles the invalid thinking, and returns an answer. The change that triggered the error remains in the developer's conversation history. Any library, proxy or gateway that performs this kind of prefix-check recovery, a workaround for changed earlier context, should report it to the caller.